An aquarium's education team has an agent assembling exhibit handouts, and the console that follows it has grown into a ladder of `if` and `elseif` checks. The developer cares about only three things: what the agent says, which tool it uses and any error.

In the Claude Managed Agents PHP SDK (`beta` namespace), each item on a session's event stream carries its kind in `$event->type`, which suits a `match` expression:

```php
foreach ($stream as $event) { // $stream comes from streamStream()
    match ($event->type) {
        'agent.message' => array_walk(
            $event->content,
            static fn($block) => $block->type === 'text' ? print($block->text) : null,
        ),
        'agent.tool_use' => print("\n[Using tool: {$event->name}]\n"),
        'session.error' => printf("\n[Error: %s]", $event->error?->message ?? 'unknown'),
        default => null,
    };
}
```

The `default => null` arm ignores every event type that the loop does not handle. This block only displays things. Answering paused tool calls and breaking on `session.status_idle` or `session.status_terminated` are separate checks placed after the `match`.